You don't need to switch on a Claude Code plugin's declared dependencies one at a time, because running `claude plugin enable` on the plugin enables them along with it. This works only when the dependencies are installed and allowed. A dependency that hasn't been installed stops the command, which prints a `claude plugin install` line for every missing dependency. A dependency blocked by your organization's plugin policy stops it too, and the failure tells you which one is blocked.